A systems administrator at a university library looks after a server that still runs Python 3.9. One of the librarians has written a script that asks Claude to draft catalogue descriptions, and she wants it moved from her laptop to that server. Before agreeing to a date, the administrator wants to know whether the machine is ready for it.

The script uses the Anthropic SDK for Python, the `anthropic` package that gives Python applications access to the Claude API. That SDK requires Python 3.10 or later, and version 3.9 falls below the minimum. The administrator therefore has to provide a Python 3.10 or newer interpreter on the server first, and then install the package into that environment:

```sh
pip install anthropic
```